**Briefing: more than ad data in Windsor.ai for Shopping Feeds**

Windsor.ai for Shopping Feeds is a Claude plugin concerned with product feeds and Shopping ads, and its reach extends to analytics, organic search and store platforms.

*Connection.* The plugin's connector, Windsor Shopping, connects to mcp.windsor.ai. Eight data sources sit on that one server: Google Merchant Center, Google Ads, Google Analytics 4, Google Search Console, Meta Ads, Microsoft Ads (Bing Ads), Shopify and WooCommerce.

*Site and app analytics.* The google-analytics-4 skill analyzes Google Analytics 4 (GA4) data through Windsor.ai. It is used when someone asks about a website's or an app's sessions, users, new users, engagement or conversions/key events.

*Organic search.* The google-search-console skill analyzes how a site performs in organic, meaning unpaid, Google Search. Clicks, impressions, CTR (click-through rate) and average position are among the measures that it covers. Both of these skills are described as analyzing data, with no mention of managing or updating it.

*Work across platforms.* For tasks that take multiple steps, the plugin includes shopping-analyst, a shopping feeds analyst for Windsor.ai. Its scope matches the server's eight sources: the three ad platforms (Google Ads, Meta Ads and Microsoft Ads), Google Merchant Center, Google Analytics 4, Google Search Console, and the store platforms Shopify and WooCommerce.